Bill Pieroni, DXC's Global AI, Strategy & Growth Executive, argues that insurance carriers "should be clamoring to increase capacity and competency of their workers." His argument is set against a talent crisis facing the insurance industry. Anthropic's DXC customer story connects it to Claude by treating the speed DXC gained, such as embedding regulatory rules in days instead of months, as added capacity.